The defense framing in the cold-start-interview skill of the litigation-legal plugin (GitHub repository anthropics/claude-for-legal) is for users who defend businesses or individuals against claims. Its risk calibration concerns exposure, reserves, settlement authority and insurance coverage, with reserves applying to in-house users only. Exposure is tendered to insurance where applicable. Demand letters are treated as items received and triaged. Discovery is defensive, which the skill spells out as responding, asserting privilege and narrowing.